# Design note: controlling Claude Code versions across an organization

An administrator rolling out Claude Code has four separate goals to consider, and each maps to a different control. The first three use managed settings, the settings that an organization enforces for its users.

**Goal 1: everyone on the same release channel.** Enterprise deployments can enforce a consistent channel, `"latest"` or `"stable"`, through managed settings. The channel setting is `autoUpdatesChannel`. Package-managed machines choose differently: Homebrew goes by cask name (`claude-code` for stable, `claude-code@latest` for latest), and apt, dnf and apk go by repository.

**Goal 2: no update below a known version.** Put the `minimumVersion` key in managed settings. Placed there, it is an organization-wide floor that user and project settings can't override. Background auto-updates and `claude update` refuse any version beneath it.

**Goal 3: no running outside an approved range.** `minimumVersion` doesn't cover this case, because it constrains updates and nothing else. To make Claude Code refuse to start when its version falls outside a range, also set the managed settings `requiredMinimumVersion` and `requiredMaximumVersion`.

**Goal 4: users stay on the version that the organization ships.** When Claude Code is distributed through your own channels, set the `DISABLE_UPDATES` variable. The similar `DISABLE_AUTOUPDATER` variable turns off background updates, while `DISABLE_UPDATES`, used in its place, also blocks `claude update` and `claude install`.

| Need | Control |
|---|---|
| Shared channel | Release channel enforced in managed settings |
| Update floor | `minimumVersion` in managed settings |
| Startup range | `requiredMinimumVersion`, `requiredMaximumVersion` |
| Self-distributed versions | `DISABLE_UPDATES` |